Before approving a new Claude plugin for his small engineering group, an IT administrator wants to know exactly what pieces it brings and where they run. For the Qrp plugin, the marketplace listing at claude.com/marketplace/plugins/qrp answers this under "What's included", which names two components. The first is called Qrp, like the plugin itself, and is marked "Runs on your computer", which fits the plugin's description as a local cryptographic inventory. The second is pqc-scan, whose job, per the listing, is to inventory the cryptography in a codebase that a quantum computer would break and report what the scan could not read. So the administrator is approving two things: the locally running Qrp component and pqc-scan. Installation goes through the listing's "Add to Claude" link.